A man hired for marketing at a wholesale cigar company turned to Claude Code, out-shipped the dev agency he had been working with, and became, in the words of a session description, "the most effective engineer his company never hired." That story, together with a framework in four parts that the listing claims anyone can borrow, is the subject of a Code with Claude session titled "13 years to 24 hours: How I used Claude to solve a problem I had no business solving."